**Four topics in a webinar on modernizing legacy code**

Anthropic and Deloitte list four learning topics for their webinar "Transform Legacy Systems into Strategic Assets: Code Modernization with AI." Each topic deals with a different part of a modernization effort.

The first, "Real-World Modernization Strategies," is about retiring old workloads. A batch job is a program that processes a set of work without user interaction, and a serverless function is a small unit of code that runs without the developer managing a server for it. Under this heading the webinar offers tested frameworks for decommissioning legacy mainframe batch jobs with serverless functions.

The second, "The Business Case for Modernization," turns to justification. Technical debt is the accumulated burden of aging or expedient code, and the webinar makes its case by quantifying what that debt costs in developer productivity.

"Implementation Guidance" is the third topic. It explains how to build a phased approach, one that begins with a pilot and ends in transformation across the whole enterprise.

The fourth, "Live Technical Demonstrations," shows a tool in use. Claude Code performs two tasks on screen: it analyzes legacy codebases, and it extracts the dependencies hidden in them. A dependency here is a reliance of one piece of software on another.